**Making sure a team's requests never leave its upstream**

Some administrators want a team's traffic to stay on one upstream of the Claude apps gateway even when it fails. Doing so means accepting that the team loses failover and that anyone outside all listed groups receives a `400`. The method is to leave no upstream open to everyone and to keep the team members' identity provider groups off all the other upstreams. In `gateway.yaml` terms, each upstream carries a `groups` list, which needs all gateway replicas on Claude Code v2.1.314 or newer.